# Worked Example: Scanning Log Files with the Claude API

**Task.** An application exposes a client tool named `read_log`, which returns the contents of one log file. A user asks Claude which of 30 files contain a particular error.

**With standard tool use.** Reading the files as a chain, Claude calls `read_log` for the first file. The contents enter its context, it reasons over them, and it calls the tool for the second file. Each call is a separate round trip, so waiting time and token use grow with every file. By the end, the context holds 30 logs, nearly all of which will not be consulted again.

**With programmatic tool calling.** This server-side feature lets Claude fold the calls into one script that runs in the code execution container. The run looks like this:

1. The script starts a loop over the file names.
2. On reaching a `read_log` invocation, the container pauses while the call executes.
3. The file contents return to the script, bypassing Claude's context.
4. An ordinary conditional checks for the error and records the file name on a match.
5. After the last file, the script outputs the matching names.

Claude sees only the output of step 5.

**Why this task fits.** Programmatic tool calling is intended for chains of many tool calls and for large intermediate results that should be filtered ahead of the context window. The log scan meets both conditions: there are 30 calls, and each returns a full file from which only a yes or no is needed.